At a university library, the cataloguing agent runs on Claude Managed Agents inside a self-hosted sandbox. It needs book metadata from a subscription API. A colleague whose agent runs in a cloud environment suggests storing the key so that the shell sees only a placeholder.

That mechanism is the vault `environment_variable` credential, and self-hosted sandboxes do not support it yet. The library can declare a custom tool instead and have its orchestrator, the process reading the session's SSE stream, make the call. In TypeScript, with `lookupOnHost` as the library's own function holding the key:

```ts
if (event.type === 'agent.custom_tool_use' && event.name === 'book_lookup' && event.evaluated_permission === 'allow') {
  const result = await lookupOnHost(event.input)
  await client.beta.sessions.events.send(session.id, {
    events: [{
      type: 'user.custom_tool_result',
      custom_tool_use_id: event.id,
      content: [{ type: 'text', text: JSON.stringify(result) }],
    }],
  })
}
```

This branch covers `allow` only; calls evaluated as `ask` or `deny` need separate handling. The container never receives the key.